**Q: My parser goes straight to the response content. Should anything come before that with Claude Mythos 5.2?**

Yes, check for a refusal first. When Claude Mythos 5.2 declines a request, the response has `stop_reason: "refusal"`, and `stop_details.category` gives the category of the refusal. Handle that case and read the category before you touch the content. In Python, with `handle_refusal` and `parse` standing in for your own functions:

```python
if response.stop_reason == "refusal":
    handle_refusal(response.stop_details.category)
else:
    parse(response.content)
```

This check belongs in any migration from Claude Mythos 5 to `claude-mythos-5-2`.